# Worked Example: Preflighting an Android App Whose Video Gets Stuck

Suppose a developer has built an Android app on Zoom's Video SDK and finds that its media state gets stuck. Before deep debugging, she opens the Video SDK Android 5-Minute Preflight Runbook (`partner-built/zoom-plugin/skills/video-sdk/android/RUNBOOK.md`) from the partner-built Zoom plugin in Anthropic's `anthropics/knowledge-work-plugins` repository.

She begins with the runbook's three quick probes. The first asks whether token issuance and the join flow succeed once end-to-end, and they do. The second asks whether audio/video publish-subscribe operations complete with the expected callbacks, and here the app fails. The third, that leave/rejoin works without leaked listener or stream state, she sets aside until media works.

Next comes the fast decision tree. Her join does not fail immediately, so the branch for an invalid or expired token or a session field mismatch does not fit. She has not updated anything, so the branch for a wrapper/native SDK version mismatch does not fit either. Stuck media state points to a listener binding/order issue or a permission/device problem.

To test ordering, she compares her code with the runbook's lifecycle: initialize the SDK client/context and register event listeners, generate or fetch the session token from the backend, join and establish media streams, then handle participant, media and control events during the active session. Her app registers listeners after joining, so she moves registration to the first step.

She then reviews state handling against the runbook's advice. Participant state should be keyed by user/session IDs, subscribe/unsubscribe transitions should be reconciled for video, audio and share streams, and reconnect and device-change events should count as first-class state transitions. With that done, she reruns all three probes.